In TypeScript, the idle-break gate for Claude Managed Agents is a `for await` loop over the session's event stream that decides when to exit:

```ts
const stream = await client.beta.sessions.events.stream(session.id)

for await (const event of stream) {
  handle(event)
  if (event.type === 'session.status_terminated') break
  if (event.type === 'session.status_idle') {
    if (event.stop_reason.type === 'requires_action') continue
    break
  }
}
```

`handle` is the application's own function and sees every event before the checks run. The `continue` keeps the loop alive while the agent waits on the client. The last `break` runs for `end_turn`, `retries_exhausted` or `budget_reached`. With a self-hosted sandbox, a `requires_action` idle with no pending tool call signals a worker failure and should not be continued forever.